**An original message changes unexpectedly after the Go SDK v2 upgrade (Claude API)**

If a Claude API message that you meant to keep intact picks up new content after a move from Go SDK v1 to v2 (API version `2026-10-21`), look for a place where it was copied and the copy was edited. With v1's single struct of `Role` and `Content`, setting `duplicate.Content` touched only the duplicate. The v2 equivalent, setting `duplicate.OfUser.Content`, is seen through both variables. The cause is that a copied `MessageParam` in v2 points to the same message as its original.